**Finding the fencing, provenance, cap and memory checks in commerce-agents**

A developer looking for the code behind fencing, provenance, caps or memory validation in the anthropics/commerce-agents shopping agent will not find it in the Messages API turn loop, `shopping_agent_runtime`. The repository calls these checks gates, and a list of them appears in `docs/safety.md`. Their implementation sits in two other packages, `shopping_agent` and `commerce_common`.